If a subagent seems to lack a permission that was granted to its own agent's IAM role, check the role of the coordinator's session. In the Claude Managed Agents beta on Amazon Bedrock, subagents in a coordinator's session act under the session's role rather than their own agent's. That session role is whichever role the session itself names; when it names none, the role comes from the session's agent, where it is stored in the field called `execution_identity`.